# Four deployment models compared in the `oss-review` skill

An open source library does not carry one fixed set of duties. The `oss-review` skill in the ip-legal plugin of Anthropic's claude-for-legal repository ranks the deployment model, meaning the way software is delivered, as the most important input after the license list itself. It instructs Claude to flag the model in the output memo, because one dependency list reviewed as SaaS and again as a distributed binary yields different obligations.

| Model | Meaning | What matters, according to the skill |
|---|---|---|
| SaaS / hosted service | Users reach it over a network and nothing ships to them | AGPL, through its network trigger; permissive attribution in any UI; SSPL, BUSL or Elastic if the software is repurposed as a competing service |
| Distributed binary | Compiled code ships to users as a desktop app, mobile app, on-prem server or CLI tool | GPL, LGPL, MPL and EPL, which all trigger on distribution; permissive attribution |
| Internal only | Used only inside the company | Most copyleft does not trigger, as there is no distribution; permissive attribution is still good hygiene |
| Embedded / firmware | Shipped in hardware or as closed-system firmware | GPL, which is especially hard to comply with here |

Two rows carry warnings. Internal use is not a complete exemption: the skill says that AGPL still triggers if users outside the company interact with the software over the network. For firmware, GPL compliance involves source disclosure, a reproducible build and, in some cases, installation information, so the skill advises planning for it before shipping rather than after.